**The allow decision for a custom tool**

Allow is one of the decisions that the server can reach when it evaluates `tools.custom.permission_policy` for a call, in the Anthropic Terraform provider's `anthropic_beta_bedrock_agent` resource (a Managed Agents agent on Amazon Bedrock). The decision appears in `evaluated_permission` on the call's `agent.custom_tool_use` event. On allow, the client runs the tool and sends `user.custom_tool_result`.